# A conversation about automating a reorganization in Claude Enterprise

Mei and Daniel run IT for a company with a Claude Enterprise (claude.ai) organization. They want to use the Claude Admin API, which manages members and invites programmatically, to bring in forty new hires and take out two departing admins.

**Daniel:** At my last job we used a Console Admin API key, the kind that starts with `sk-ant-admin`. Do we need one here?

**Mei:** No, that key is for Claude Console organizations. We're on Enterprise, so our script authenticates with an Enterprise Admin API key, which is created in claude.ai. The members, invites and organization info endpoints all apply to us.

**Daniel:** Good. I'd like to send all forty invites today. The second group starts in six weeks.

**Mei:** Their invites would be dead by then. An organization invite expires after 21 days.

**Daniel:** Can we set a longer period for that group?

**Mei:** We can't. The 21 days aren't configurable. Have the script send each invite close to the person's start date, and delete any pending invite that we no longer need.

**Daniel:** That leaves the two admins. I was going to add them to the removal list.

**Mei:** Keep them off it. In an Enterprise organization the Admin API can't remove organization admins. One of us has to do it in claude.ai organization settings, at https://claude.ai/admin-settings.

**Daniel:** So the script sends invites in timed batches, and the admin removals go on our manual checklist.

**Mei:** Yes, and have the script flag any admin that appears on a removal list, so that we notice and handle that person in settings.